**What a Claude gift subscription includes**

A Claude gift subscription bought during the period when gifts were on sale gives the recipient full access to all features of the plan that the buyer selected. The gifted plan comes with its complete feature set. This describes gifts that were already purchased, since new Claude gift subscriptions are currently unavailable to buy.